**Which role can an automated invite carry in Claude Enterprise?**

A provisioning tool has to pick a role at two moments: when it invites someone and when it changes a current member's role. At both, the Admin API offers only non-administrative choices. Someone who needs to become an owner or membership admin gets that role in claude.ai organization settings instead. The two values that code can assign are `user` and `managed`.